**When Cowork works on my local files, does everything stay on my machine?**

*I start my Claude Cowork tasks from the Claude Desktop app, so I figured the processing all happens locally. And can I quit the app while it works?*

The processing isn't local: the files that Claude uses are processed on Anthropic's servers. For a Cowork task started from Claude Desktop, the app is the link between Claude and your computer. Claude reaches your local files through the app while the app is open, and it saves deliverables to your computer in the same way. Leave Claude Desktop open while a task needs to read your files or save its results, since both depend on the app.